**How do I tell if a Claude model is deprecated, and since when?**

*We want a nightly job that flags models on their way out. What should it read?*

Read two fields from each model returned by the Claude API's beta List Models endpoint, `GET /v1/models`. The `lifecycle` field holds the current stage: `active`, `deprecated` or `retired`. The `deprecated_at` field is an RFC 3339 datetime string for the model's most recent deprecation. It has a value for `deprecated` and `retired` models and stays `null` while the model is `active`.

If the job also reports model age, use `created_at`, the RFC 3339 time at which the model was released. Treat it with some care: when the release date is unknown, it may hold an epoch value instead of a real date.